# Design note: tokens in the remote Microsoft 365 connector

The remote Microsoft 365 connector for Claude Desktop on 3P gives Claude access to an organization's Outlook, OneDrive, SharePoint, and Teams data through a service that Anthropic hosts. The work is divided between the desktop app and that service.

**Authentication happens against the customer's tenant.** Claude Desktop signs in with an app registration that the organization creates in its own Microsoft Entra tenant.

**Microsoft Graph calls come from Anthropic's service.** Microsoft Graph is the API through which the connector reaches Microsoft 365 data. The connector service makes those calls on behalf of the signed-in user. It calls `graph.microsoft.com` from Anthropic's infrastructure, so user devices need no egress to Graph.

**Each request carries its own token exchange.** The desktop sends its delegated access token, a token that acts for the signed-in user, with every request. The service exchanges that token on-behalf-of the user for a short-lived Graph token. Neither token is persisted server-side beyond the request.

**Long-lived credentials stay out of Anthropic's hands.** Anthropic never holds the tenant's client secrets, and it never holds the user's refresh token. The refresh token, which lets the desktop renew access without prompting the user again, remains encrypted on the user's device.

Data in transit does pass through Anthropic's infrastructure, which is based in the United States, and Anthropic does not collect or store the data that transits the server. What Claude reads becomes part of the conversation, which goes to the organization's inference provider. An organization that wants all Microsoft 365 traffic to stay between the user's device and Microsoft uses the local connector instead.